Four tools, named `ZohoMCP_executeTool`, `ZohoMCP_getFeatures`, `ZohoMCP_getSchema`, and `ZohoMCP_listTools`, appear under the Tools heading of one listing on the Claude marketplace. They belong to the Zoho Desk MCP connector, the integration that enables AI assistants to interact with customer support data, such as tickets, contacts, accounts, and support activities, through natural language.